**Starting from an artifact someone else made**

*Question:* I've built a few Claude artifacts already and I'm out of ideas. Is there anywhere to see what others have made, and could I use one as a starting point?

*Answer:* Try Explore, if it's available in your region and organization. Explore is a beta page, on the web and in the Claude desktop app, where coworkers browse shared artifacts. On Team and Enterprise plans, artifacts shared with everyone in the organization may show there. You can browse it for ideas, and when you find an artifact you like, you can make your own version of it. Because availability depends on both region and organization, not every user has the page.